Exiting a session in the Zoom Video SDK UI Toolkit can mean different things, and each has its own method. To leave while keeping the UI intact, an app calls `leaveSession()`. To end the session and take the UI away, it calls `closeSession()`. To clean up the toolkit instance itself, it calls `destroy()`. Starting a session is the job of `joinSession()`. The Zoom plugin's ui-toolkit skill groups these four as core methods and shows cleanup following a closed session:

```javascript
uitoolkit.joinSession(document.getElementById("container"), config);
uitoolkit.onSessionClosed(() => uitoolkit.destroy());
```